**Remind, redirect, trim: doing each without rewriting the past**

Long agent sessions on Claude Fable 5.1 tend to need reminders, new directions and trimming, and editing earlier content for any of them fails the Claude API's prefix check on thinking blocks. For a reminder that should last one turn, append a `role: "system"` entry with `clear_at: "next_user_message"`. That entry is a turn-scoped system message, a beta feature enabled by `mid-conversation-system-clear-at-2026-08-21`. For different instructions or tools, leave `system` and `tools` alone and send a mid-conversation system message. For a history that has grown too long, rely on server-side compaction or context editing.